**Q: A colleague keeps talking about the "brain" and "hands" in Claude Managed Agents. What do those mean, and what lives where?**

These are Anthropic's names for two components of Claude Managed Agents that are kept separate by design. The "brain" is the harness, which calls Claude. The "hands" are the sandbox, which is where the agent's code runs. The dividing line is specific: the agent's code executes inside the sandbox, while the agent loop, the session history, and vault secrets all stay outside it. Vaults are the Managed Agents feature designed to keep credentials out of the sandbox. Anthropic lists this split as one of four security principles, and says it applies whether Anthropic or the customer does the hosting.